Pairing Claude message batch results with their requests by counting positions is unreliable in C#. A loop counter says nothing about which request an item answers, since the Anthropic C# SDK's `ResultsStreaming` may return items in a different sequence from the one submitted. The dependable link is the label chosen at submission. A request sent with `CustomID = "req-1"` comes back with that same string in `item.CustomID`.

```csharp
await foreach (var item in client.Messages.Batches.ResultsStreaming(batch.ID))
{
    if (item.CustomID == "req-1")
    {
        Console.WriteLine("This item answers req-1");
    }
}
```